**From a plain description to a formatted SKILL.md**

Turning a natural language description into a skill for Claude involves writing a SKILL.md file in the proper format, frontmatter included, and deciding on a structure and on the trigger phrases tied to when the skill loads. An author can hand the generation and formatting to a helper and receive suggestions for the phrases and structure. According to Anthropic's Complete Guide to Building Skills for Claude, that helper is the skill-creator skill.